**Q: Paying twice for the same subagent work is my worry. Does the Claude orchestration mode example need a database to remember finished subtasks?**

No database is involved. The Python example for the Claude API, which fans a task out to parallel subagents, keeps a small journal in one local JSON file. The journal is content-addressed: each key is the SHA-256 hash of a subagent's prompt, and each value is the result that subagent produced. Before a subagent is dispatched, the code looks for the hash and hands back the stored result if it finds one:

```python
key = hashlib.sha256(prompt.encode()).hexdigest()
cached = _load_journal().get(key)
if cached is not None:
    return cached
result = compute()
```

Here `_load_journal()` reads the JSON file, and `compute()` runs the subagent. The journal exists because a fan-out of dozens of subagents is expensive to begin again from zero.